A Claude Console organization exists for building with the Claude API. Its administrator manages it in the Claude Console, at platform.claude.com/settings/organization. Two arrangements are possible. The organization can be linked under a parent organization, the top-level container that a company with Claude Enterprise normally has, or it can stand alone with no parent. The other kind, a Claude Enterprise organization, is for using Claude apps such as claude.ai.